The Comparable Goal Substitution framework, found in the Problem Inversion Strategies reference of Anthropic's Bio-Research plugin, has six steps for a project whose original goal is out of reach. The researcher states the original goal, gives the specific reason it failed, and lists what can be done with current data and tools. Next come three options for comparable goals, an analysis of which is most valuable, and finally a communication strategy that decides how to frame the chosen goal.